Ines, a data engineer, spends long afternoons in one Claude Code session and keeps a phone alarm to remind her to get her changes checked. She would like the check to happen without her typing anything.

Claude can start the `/code-review` skill on its own in two ways. Ines can ask in plain language, for example "please review my changes," and Claude can run the skill. She can also create a session-scoped scheduled task whose prompt is:

```text
/code-review
```

That task runs the review, which replaces the alarm. One limit applies: a session-scoped scheduled task never launches the cloud review, the deeper review requested with the `ultra` argument. Ines should therefore schedule `/code-review` without `ultra`, and type `/code-review ultra` herself when she wants the cloud version.